# Design note: how models work in Claude's voice mode

Voice mode is the beta feature for spoken conversations in the Claude apps on mobile, desktop, and the web. Its handling of models comes down to a few rules.

**The pool of models.** Voice mode is able to use the same Claude models that serve text chat. It is therefore not limited to quick questions and can keep up with harder ones. Two conditions narrow the pool. First, the user's plan determines which models are available. Second, Claude Fable is not currently offered in voice mode.

**The starting model.** When a user turns voice mode on, it begins with whichever model that user last used in text chat, for example Sonnet, Opus, or Haiku. It then switches automatically to the newest generation of that model. Someone whose last text chat used an older generation of Opus will therefore be speaking with the latest Opus generation.

**Changing models.** The model selector remains available in voice mode, and tapping or clicking it switches models during the conversation. The selection is made at the level of the model, with no option to name a specific generation.

**Usage.** Speaking instead of typing does not place a conversation outside the plan's limits. Voice conversations are counted against the regular usage limits of the user's subscription plan.